Samira comes from a security team and has been asked to help review the Anthropic SDK for TypeScript. She drafts two findings. One says that a program using the library could tamper with its own keys or usage reporting. The other says that some code assumes the type of a request body without verifying it.

Both belong to what `REVIEW.md` in anthropics/anthropic-sdk-typescript says not to report. The general list excludes what an application can do to its own process, credentials or telemetry. The repository's own rules, which cover its hand-written code, exclude a plain cast of a middleware's `ctx.options.body` to its generated type with no runtime check. A cast tells TypeScript to treat a value as a given type without testing it while the program runs.

Since her second finding was exactly such a cast of `ctx.options.body` in a middleware, Samira drops both drafts.